Two checks exist in the intake script of a geology field-report platform: a lookup in a list from Anthropic, and the company's own screening rules, which Anthropic signed off on in writing. The script runs the lookup first and logs only "pass" or "fail." Its maintainer wonders whether order matters.

For Enterprise Frontier Safeguards (EFS) on Claude Platform, it does. Eligibility criteria that Anthropic approved in writing are applied to the customer first. The platform records three things: the criteria, the date, and the result, so a bare pass/fail log is too little.

A customer who meets the criteria and has a direct agreement with the platform can be marked as eligible without the list. Failing the criteria isn't the final answer, because the platform then also checks Anthropic's eligibility list. The script should swap its two steps and expand its log.